**Can I inspect what happens between steps?**

*Experienced backend dev here. If I chain calls to Claude, do I get any visibility into intermediate output, or only the final answer?*

You see all of it. In a workflow, where your code sends several requests in a fixed order, every step is a separate request. That means you can log a step's output, grade it, and check it before the following request runs.

Take a support workflow whose first request sorts tickets into refund, technical question, or general question. Your code can verify that the answer is one of those three kinds before sending the second request. Any other answer gets routed to a person instead of continuing down the chain.